A water-quality analyst has finished a long analysis with Claude Science in Claude and owes her supervisor a write-up by Friday. Her usual method is to paste numbers from the chat into a document and note by hand where each one came from. The supervisor reads everything in Word.

Claude Science can produce the write-up. She asks Claude for a report of her analysis, with the numbers footnoted to their sources, which replaces her handwritten notes on each value's origin. She can ask for the report as a Word file, for example: "Write a report of this analysis with footnoted numbers, as a Word file."

Claude can make mistakes, so she should check the results herself before relying on them.